**Interleaved requests on one MCP transport**

Requests that arrive one after another on a single transport may have nothing to do with each other, because a Model Context Protocol (MCP) client is free to mix unrelated requests there. A server that reasons "same process, therefore same conversation" breaks the 2026-07-28 rules, which forbid using connection or process identity as a stand-in for session or conversation continuity. The principle behind this is that an open connection, a STDIO process included, represents neither a conversation nor a session in MCP.